**An early failure caused by a bad skill name (Claude Agent SDK)**

A Claude Agent SDK call can fail over a skill name before the Claude Code process has even started. The cause is an entry in the `skills` list, which names the Agent Skills Claude may invoke, that can't serve as an exact skill name. From version 0.2.129 of the Python Agent SDK and version 0.3.221 of the TypeScript Agent SDK, such a list is refused up front, while earlier versions had no such check. The function that performs the rejection is `query()`.

```python
from claude_agent_sdk import ClaudeAgentOptions

# Python 0.2.129 and later: refused when passed to query()
options = ClaudeAgentOptions(skills=[""])
```